Overnight, a subtitle-translation agent on the Claude API got stuck on one film: a 400 said an earlier reasoning block no longer matched the conversation, and the job queue resubmitted the identical request until morning.

That is the preserved-thinking error, raised when history before a replayed `thinking` block has changed. Resending the refused body is a mistake. The documented recovery is to retry once with the beta header `thinking-binding-controls-2026-08-01` and, inside `thinking`:

```json
"block_binding": {"prefix_mismatch_behavior": "drop_block"}
```

Store that choice with the film's session so every later request sends it too, including after the process restarts. Patching one request at a time is the other mistake. Where the setting cannot be sent, thinking is off, or a secret, personal data or injected text was removed, strip the invalid thinking by hand instead. The edit itself still needs fixing.